**Since the Claude Office add-in now talks to our proxy through `azure_base_url`, I can drop `azure_resource_name` from the manifest, right?**

No, leave it in. When a Foundry direct connection is routed through your own gateway, `azure_resource_name` remains required, and it identifies the Microsoft Foundry resource sitting behind that gateway.

The parameter you may be able to drop is `azure_api_key`. On this path it holds the key your gateway expects in the `x-api-key` header. If your users sign in keylessly with their Microsoft Entra ID tokens, omit it. The three parameters are:

| Parameter | Value |
| - | - |
| `azure_resource_name` | Foundry resource name (required) |
| `azure_base_url` | Gateway base URL |
| `azure_api_key` | Key sent as `x-api-key`; omitted with keyless sign-in |